Onboarding a repository of plugins in Claude Enterprise alternates between code and claude.ai. A script can examine the content beforehand by sending `POST` to `/v1/organizations/plugin_marketplaces/validate_repository` or `/v1/organizations/plugin_marketplaces/validate_archive`. The marketplace is then created and linked to its repository in claude.ai, which is also where it would be deleted. Afterward, code can discover its ID with `GET /v1/organizations/plugin_marketplaces` and read it with `GET /v1/organizations/plugin_marketplaces/{marketplace_id}`. The scripted steps use the plugin marketplaces resource of the Plugins API.